When a researcher uses AI to come up with ideas, gather data, analyze it or write, neither side does the whole job. Turns alternate: the AI handles certain steps, the researcher keeps others, and the researcher is the one who chooses the split. That division of labor is the key takeaway of "See how scientists are using AI," a lesson in the Claude Academy beta course AI Fluency for Scientists.